Priya, a product counsel, has a launch meeting in ten minutes and wants her AI review tool usable before she walks in. A long questionnaire is out of the question.

The cold-start-interview skill, which sets up the ai-governance-legal plugin in Anthropic's claude-for-legal repository, opens with a preamble of 3-4 short lines and asks "Quick or full?" before anything else. Priya can choose quick.

The quick setup takes 2 minutes. It captures her role, her practice setting and which AI regulatory regimes apply, with the EU AI Act, NIST and state AI laws named in the preamble. It also supplies working defaults for three things: use-case triage thresholds, the format of an AI impact assessment (AIA), and vendor AI positions. The full setup takes 15 minutes, and the preamble says she can upgrade to it at any time.